**`repository_limit_exceeded` in the Claude Tag organization API (beta)**

`repository_limit_exceeded` is an HTTP 400 error of Anthropic's beta Claude Tag organization API. It signals that the update adds an entry and that either the request or the Bundle would hold more than the limit. A Bundle is the Claude Tag resource that grants read-only or write access to repositories. The error's `details` value is a `BetaRepositoryLimitExceededErrorDetails` object that contains just `error_code`.

```
details: BetaRepositoryLimitExceededErrorDetails
  error_code: "repository_limit_exceeded"
```